**Q: After installing `claude-agent-sdk` for Python, what do I use in place of `ClaudeCodeOptions`?**

The type is called `ClaudeAgentOptions` in the Python Claude Agent SDK. The rename was one of the v0.1.0 breaking changes for code coming from the Claude Code SDK. Update both the import and each place where you construct the options:

```python
# BEFORE (claude-code-sdk)
from claude_code_sdk import query, ClaudeCodeOptions

options = ClaudeCodeOptions(model="claude-opus-4-7", permission_mode="acceptEdits")

# AFTER (claude-agent-sdk)
from claude_agent_sdk import query, ClaudeAgentOptions

options = ClaudeAgentOptions(model="claude-opus-4-7", permission_mode="acceptEdits")
```

In this example the `model` and `permission_mode` arguments carry over as they were, while the module name and the class name are both new.